**`IBOAdmin`: `CanStartBO`, `StartBO` and `StopBO`**

`IBOAdmin` is the interface for the Admin role in the Zoom Windows Meeting SDK, and it manages breakout rooms once they have been created. `StartBO()` opens the rooms and `StopBO()` ends them. Before starting, the Zoom plugin example in Anthropic's knowledge-work-plugins repository calls `CanStartBO()`; when that returns false, it prints a message advising a check that rooms are created and users assigned.

```cpp
if (!admin->CanStartBO()) {
    std::cerr << "[BO] Cannot start BOs - check if rooms are created and users assigned" << std::endl;
    return;
}

bool success = admin->StartBO();
```